What happens to thinking when a Claude API request says nothing about it? For Claude Sonnet 5 and later and Claude Opus 5 and later, dropping the `thinking` parameter does not switch thinking off; the request gets adaptive thinking. Both TypeScript parameter objects below end up in that mode on Claude Opus 5.6, one by omission and the other by naming `thinking: { type: "adaptive" }`.

```typescript
const implicit = {
  model: "claude-opus-5-6",
  max_tokens: 64000,
  messages: [{ role: "user", content: "Analyze this problem" }],
};

const explicit = { ...implicit, thinking: { type: "adaptive" } };
```